Final list cost can end up above the limit set for a Claude Managed Agents (beta) session that uses async tools. Two things explain it: open scripts and their open calls may keep going and keep adding cost until they finish, and a call approved by the developer after the limit is hit is executed anyway. What the limit does block is new calls. That limit is the cap of the session budget.